A freelance web developer named Tomás has written a little customization for Claude Code, and two friends want a copy. One of them works in the terminal and the other uses the desktop app.

What Tomás wrote is a mod, a small TypeScript function that changes how Claude Code works. Mods, which Anthropic introduced on October 1, 2026, ship inside plugins, so installing and sharing one follows the same path as any other plugin. To share his, Tomás packages it in a plugin and submits that plugin to the Claude directory. His friends can then install plugins that include mods from the directory, or by running this command in the CLI:

```
/plugin
```

Mods work in the Claude Code CLI and in the desktop app, so the mod system covers both friends' setups.